**Using Claude in office files through Bedrock, Vertex AI, Foundry, or a gateway**

Organizations that run Claude through Amazon Bedrock, Google Cloud Vertex AI, Azure AI Foundry, or an LLM gateway can use those platforms with Claude for Microsoft 365. The same route, known as third-party inference, is not yet open in Google Docs, Sheets, and Slides. Each user of the Claude for Google Workspace beta has to sign in with a Claude account instead.